**`BetaRefusalFallbackMiddleware` with fast mode (Python SDK)**

`BetaRefusalFallbackMiddleware` provides client-side fallback in the Anthropic Python SDK: it retries a refused Claude API request on the models you list. With this client, a refused fast mode request to Claude Opus 5.5 goes to Claude Opus 4.8 at standard speed, because `None` removes `speed` from the retry. `response.model` shows which model served it.

```python
from anthropic import Anthropic, BetaRefusalFallbackMiddleware

client = Anthropic(
    middleware=[
        BetaRefusalFallbackMiddleware([{"model": "claude-opus-4-8", "speed": None}]),
    ],
)

response = client.beta.messages.create(
    model="claude-opus-5-5",
    max_tokens=1024,
    speed="fast",
    messages=[{"role": "user", "content": "How do I prevent buffer overflows in C?"}],
)
print("Served by", response.model)
```